Some retail employees are meant to act as resources that their colleagues can turn to on AI. Anthropic recommends giving these people deep technical training, which takes in advanced features as well as prompt engineering techniques suited to retail use cases. In its Enterprise AI Transformation Guide for Retail, under Step 3, "Scale impact," Anthropic calls this audience power users and champions.